A ski-rental shop closes its booking assistant for the summer. The developer wants to put everything away in April and bring it back in November, and `.archive()` looks like the right drawer.

In Claude Managed Agents it is a one-way step. Archiving is permanent on every resource, and no unarchive exists. An archived agent, environment, session, vault or credential becomes read-only, and an archived memory store blocks writes. In November, new sessions couldn't reference the archived agent, environment or memory store.

For a seasonal pause, leave the resources as they are, keep the stored agent ID, and start sessions again when the shop reopens. Don't call `.archive()` as cleanup on a session or on a production agent, environment, vault or memory store. Archive or delete only as an explicit, deliberate decision.